# Reference: terms you meet while checking an EFS workspace

These entries cover the final setup check for Enterprise Frontier Safeguards (EFS), a beta feature, on Claude Models on Google Cloud (Anthropic managed).

**Test request.** A request sent to the new workspace to confirm the setup. It must hold no sensitive data, because the bucket selection might not have taken effect yet.

**Anthropic-managed storage.** The place where Sealed Safety Data might go, in place of your bucket, until your bucket selection takes effect. It is the reason test requests have to stay non-sensitive.

**Sealed Safety Data.** The data in the new objects that appear in your bucket after you send test requests. Their arrival is evidence about Sealed Safety Data alone. It doesn't show whether Transcripts or Safety Cases (the cases that your team reviews under EFS) are arriving.

**`safeguards-data/slab/`.** The path inside your organization's folder of the bucket where you look for a new object. Send only test requests until 10 minutes after the first one arrives.

**Bucket already in use.** A bucket that another workspace already sends data to. New objects under `safeguards-data/slab/` in such a bucket don't show that your new workspace's change took effect. Ask your Anthropic account team before you send real traffic.

**Cases, transcripts.** A setting listed under **Data retention** when you select a workspace on the Workspaces page of the Claude Console. It should show your bucket. When it's absent, or when it shows anything else, don't send real traffic until you have contacted your Anthropic account team.